Logs that show zero stream errors can still hide responses that were cut short for a possible policy violation. When a safety classifier stops a response on the Claude Messages API, the stream shuts down just as a successful one does, without an error event. The only place to spot the stop is the end: `message_delta` carries the stop reason `"refusal"`, then `message_stop` finishes the stream. Claude Platform calls this outcome a streaming refusal.